Attached Git repositories, agent uploads, `git push` and the Files API are the file transfer routes for self-hosted Claude Managed Agents on Kubernetes and Docker Compose. No API serves the sandbox's working directory (`/workspace`). Repositories attached to the session bring files in. To send files out, the agent uploads them or runs `git push`. The Files API is an additional option that attaches files to a session and downloads the session's outputs.